**Do we have to join a beta to bring our own key?**

*Q: I heard customer-managed keys on Claude Platform come bundled with Enterprise Frontier Safeguards. We'd rather not adopt a beta product just for encryption. Are we stuck?*

You aren't. Enterprise Frontier Safeguards (EFS) is in beta, and it is one route to customer-managed keys (CMEK), but it isn't mandatory. CMEK means Anthropic encrypts your data with a key held in your own AWS KMS, Google Cloud KMS, or Azure Key Vault.

Without EFS, contact your Anthropic account team about CMEK access, or apply for Enterprise Data Controls. Organizations that do use EFS get CMEK access through the access step of setting up EFS on Claude Platform.